A bakery's wholesale-order chatbot saves each Claude reply by gluing together the strings it printed: one variable for the reasoning summary, one for the answer. When a café owner asks a follow-up, the developer plans to send those two strings back as Claude's earlier turn.

That shortcut leaves something out. A thinking block streamed from the Claude API carries a signature as well as its summary, and the signature streams last. A Python loop that only handles `thinking_delta` and `text_delta` events never stores it.

The printing loop is for display only. To continue the conversation after streaming with `thinking={"type": "adaptive", "display": "summarized"}`, the chatbot should build the final message with the SDK's helper, which keeps the signature. That message, and not the hand-assembled strings, is what represents Claude's turn in the next request.